# Design note: managing Claude Code background work across an organization

Administrators deploy managed settings to configure Claude Code for their users. Two keys shape background activity.

## Option A: turn background agents off

```json
{
  "disableAgentView": true
}
```

This Boolean removes background agents and agent view, which covers `claude agents`, `--bg`, `/background`, and the on-demand supervisor. Any settings file accepts it, and placing it in managed settings enforces it for the organization. Left unset, agent view stays available. The related variable, `CLAUDE_CODE_DISABLE_AGENT_VIEW`, switches agent view off for a single session and cannot bring it back once the setting has disabled it. The reverse also holds.

## Option B: route background processes through a launcher

```json
{
  "processWrapper": "/opt/corp/launcher --profile claude"
}
```

The string is an argv prefix placed ahead of the background processes that Claude Code starts, and Claude Code adds its own command line after it. The launcher has to `exec` into Claude Code and obey the launcher contract. The key works on macOS and Linux, needs v2.1.210 or later, and belongs in user or managed settings only. Without it, background processes start unwrapped.

Plan around two behaviors. The `CLAUDE_CODE_PROCESS_WRAPPER` variable outranks the key, and a background session uses whichever launcher the background service was started with.

## Validate managed values before rollout

If the same deployment sets `crossSessionInbound`, which controls messages from other sessions, check its spelling. Claude Code warns about an unrecognized value and, in managed settings, treats it as `refuse` until an administrator corrects it. The same mistake in a user, project, local, or `--settings` file acts as a `hold` there until fixed or removed, unless other settings result in `refuse`.